# Troubleshooting: `ant apply` in CI Creates Duplicate Resources

**Symptom.** A GitHub Actions workflow runs `ant apply --yes .` (the `ant` CLI command, version 1.30.0 or later, that syncs Claude API resources with files), and a later run creates the same agents or scheduled deployments a second time. Alternatively, the later run refuses to apply.

**Cause.** `claude-lock.json`, the lockfile that maps files to resource IDs, was updated by the earlier run but never landed on the default branch. The next run has no record of the new resources and creates them again, scheduled deployments included. If the earlier run also updated a resource, the result is a refusal instead.

**Check 1: are direct pushes blocked?** GitHub rules that forbid direct pushes to the default branch stop the workflow from pushing its lockfile commit. Add a GitHub App to the ruleset's bypass list, then pass that app's installation token as `token` in the `actions/checkout` step.

**Check 2: is the commit skipped after a failure?** An apply that fails partway still records what it created, so the lockfile has to be committed in that case too. Give the commit step this condition:

```yaml
- name: Commit the lockfile
  if: always()
```

**Check 3: does Git track the lockfile?** A step built on `git diff --quiet claude-lock.json` and `git commit -am` commits changes only to a lockfile that Git already tracks. Run the first `ant apply` on your own machine, commit the resulting `claude-lock.json`, and enable the workflow afterward.